One hour is the access token lifetime that the Zoom plugin's OAuth flows guide gives for apps authorizing browserless devices. For the refresh token it gives no fixed figure, saying only that the lifetime varies, that about 90 days is common for some user-based flows, and that this should be treated as changeable behavior. An app needs a Client ID and a Client Secret to use the flow in question, Zoom's Device Authorization Flow.